**If I decode the projected EKS token for the Claude API, which claims should I see?**

*Debugging a pod in namespace `inference`, service account `inference-worker`.*

The token used for Workload Identity Federation is a JSON Web Token (JWT) signed by your cluster's OIDC issuer, which appears as `iss`. Its `sub` follows the Kubernetes form `system:serviceaccount:<namespace>:<service-account-name>`, and the `serviceAccountToken` projection sets `aud` to `https://api.anthropic.com`. A `kubernetes.io` claim holds the namespace and the service account's name and uid, alongside `exp`, `iat` and `jti`:

```json
{
  "iss": "https://oidc.eks.us-west-2.amazonaws.com/id/6FA42E7BFDE8549CB...",
  "sub": "system:serviceaccount:inference:inference-worker",
  "aud": ["https://api.anthropic.com"],
  "kubernetes.io": {
    "namespace": "inference",
    "serviceaccount": { "name": "inference-worker", "uid": "..." }
  },
  "exp": 1775524120,
  "iat": 1775523520,
  "jti": "..."
}
```

An `aud` of `sts.amazonaws.com` marks the separate token meant for AWS API calls.